Describing a task is often enough to use a plugin's skill while chatting in claude.ai or the Claude desktop app, because Claude loads the skill when the task fits. If you'd rather decide which one runs, start with `/` in the message box. Every skill shown is labeled with its plugin, and entering the plugin's name or `plugin-name:skill-name` filters the choices so you can select from the `/` menu.